**Finding the right ID for the sign-in restriction**

An endpoint administrator at a university is building a managed profile that limits Claude Desktop sign-in to the university's organization. Her notes contain a UUID that a colleague generated during an earlier setup, and she is about to paste it in.

That would probably be the wrong value. The key she needs, `forceLoginOrgUUID`, takes the Claude organization's ID. It doesn't take `deploymentOrganizationUuid`, which is a UUID that an administrator generates.

To get the correct pair, she goes to **Organization settings > Desktop 3P > Connection**. Under **Desktop sign-in**, she finds the **Allow only this organization with device management (MDM)** row and copies both the **Key** and the **Value**. She then adds them to the managed profile. Devices should already run Claude Desktop 2.37337.0 or later, since earlier versions ignore the Enterprise Admin Console when this key is set.